The README of the `claude-code` Dev Container Feature, in anthropics/devcontainer-features, gives a recommended configuration for most setups. It advises explicitly adding two features to `devcontainer.json`: the Node.js feature and the Claude Code feature, which installs the Claude Code CLI and needs Node.js and npm. The recommended block is:

```json
"features": {
    "ghcr.io/devcontainers/features/node:1": {},
    "ghcr.io/anthropics/devcontainer-features/claude-code:1": {}
}
```